**Decision guide: where to set effort in Claude Code**

An effort level such as xhigh can be set in more than one place. The right one depends on where the work runs.

**One hard turn in the interactive terminal.** Type the keyword `ultrathink` in the prompt. Claude Code 2.1.311 (October 26, 2026) changed it to run that turn at xhigh effort. The change covered Opus 5.5, Sonnet 5.5, Haiku 5.5 and Fable 5.1, used through Anthropic's API.

**A turn that is already under way.** Typing `ultrathink` while Claude is working raises the effort for the rest of that turn, on the same models and under the same conditions.

**Unsure whether the keyword will count.** Look for the rainbow coloring on the word. As of 2.1.311 it shows only where the keyword can raise effort. It stays off when the word is in quotes or is part of a file path, such as `notes/ultrathink.md`.

**A routine that runs in the cloud.** Use the model picker when creating or editing the routine. Version 2.1.312 (October 27, 2026) added an effort level there. The same release added a Bash editor to the setup script box in cloud environment settings, with colors, line numbers and a Copy button.

**A usage limit message appears.** Version 2.1.312 renamed the 5-hour window in these messages: the "session limit" became the "5-hour limit". The VS Code extension adopted the same term and began showing the reset as a clock time, for example "Resets at 3:10 PM".